**Questions from Maintainers of Existing Zoom Apps**

The answers here draw on the zoom-oauth skill, a reference in the partner-built Zoom plugin hosted in anthropics/knowledge-work-plugins. Scopes are the OAuth permissions an app holds; classic scopes are Zoom's legacy kind and granular scopes are the newer, fine-grained kind.

**Where does a scope migration start?**
It starts under Manage, by selecting the app and editing it. The first **Migrate** click happens on the Development tab of the Scope page. The maintainer then goes through the auto-assigned granular scopes, drops what is unnecessary, marks optional scopes and tests. The **Migrate** click on the Production tab comes last.

**Does migrating trigger a review?**
The skill says no review is needed when the change consists only of migrating or reducing scopes.

**Do current users switch to granular scopes immediately?**
They do not. Their tokens continue with classic scope values until re-authorization. New users get granular scopes once the migration is done.

**How can an app request more scopes and include those already granted?**
The authorize URL takes `include_granted_scopes` together with the additional scopes:

```
https://zoom.us/oauth/authorize?...&include_granted_scopes&scope={additional_scopes}
```

**What is shown in a meeting when an app has live access to content?**
Zoom's Active Apps Notifier (AAN) shows apps with real-time access to content during a meeting. Its icon and tooltip display the app info, the content type being accessed and the approving account. The feature is supported in Zoom client 5.6.7+ and Meeting SDK 5.9.0+.